A graduate student maintaining her lab's analysis scripts keeps getting questions back from her coding assistant, and she would prefer that it go and look for itself. In Claude Code, that balance depends on the effort level, the setting that controls how much work Claude does on a request. Lydia Hallie's article of July 7, 2026 describes both ends. At a higher effort level, Claude takes more actions before it comes back to the user, for example reading files, running tests and double-checking. At lower effort, it would rather ask the user for more context than spend tokens (the units of text it generates) figuring something out on its own. To get more independent investigation, the student raises the effort level; at a lower one, she should expect to supply more context herself.